A budgeting chart for a pet-insurance triage bot has a bar with no label. The developer traces it to rows where the project column is empty and wonders whether some spending lost its attribution.

The attribution is intact. In reports from the legacy Usage and Cost API on Claude Platform, the organization's default workspace appears with `null` as its `workspace_id`. Those rows are the usage and cost of the default workspace, so the chart can label that bar accordingly.

The default workspace does have a real ID with the `wrkspc_` prefix, like any other workspace. The Usage and Cost Analytics API reports its usage and cost under that ID. Code that reads from both APIs has to treat `null` in the legacy reports and the default workspace's `wrkspc_` ID in the Analytics API as the same workspace.